**Calling a server tool when a user clicks a button in an MCP App**

A button such as "Get Server Time" needs fresh data from the server each time someone clicks it. In an MCP App, the interactive UI of a Model Context Protocol server, the TypeScript code can start that tool call itself through `callServerTool()` on the `App` instance from `@modelcontextprotocol/ext-apps`. The request travels to the server and back on each use, and the interface should be built to cope with that delay.

```typescript
const getTimeBtn = document.getElementById("get-time-btn")!;
const serverTimeEl = document.getElementById("server-time")!;

getTimeBtn.addEventListener("click", async () => {
  const result = await app.callServerTool({
    name: "get-time",
    arguments: {},
  });
  const time = result.content?.find((c) => c.type === "text")?.text;
  serverTimeEl.textContent = time ?? "[ERROR]";
});
```